**One endpoint in front, one subprocess per session behind**

A client that talks to a persistently hosted Claude Agent SDK agent reaches it through an HTTP or WebSocket endpoint on the container. Behind the endpoint, the container tracks which long-lived query belongs to each active session, along with the `claude` CLI subprocess that the SDK spawned for it. The subprocess itself does not listen on the network. This mapping from active session to query and subprocess is how the long-running session pattern works.